**Reading `response.content` by block type**

`response.content` in the Claude Python SDK holds the content blocks of a Messages API response, and each block has a `type`. With thinking, Claude's pre-answer reasoning, the first block isn't always the answer, because thinking blocks come ahead of it. Check the type of each block instead of relying on position. Here `response` is the value returned by `client.messages.create`:

```python
for block in response.content:
    if block.type == "text":
        print(block.text)
```